`POST /v1/agents`, called as `agents.create()` in the SDKs, creates the persisted agent config in Claude Managed Agents (beta). Five settings live on this call: `model`, `system`, `tools`, `mcp_servers` and `skills`. Two values from the result should be stored, `agent.id` and `agent.version`. Sessions use the ID to reference the agent, and the ID together with the version lets a session pin one exact revision of the config.